To stop Claude from using location data to improve features such as web search, an administrator opens the settings for the organization's plan: Enterprise Plan settings or Team Plan settings. Disabling it there ends the optional use of location for product features. It has no effect on the coarse-grained location that Anthropic infers to prevent abuse and check compliance with its terms, which cannot be toggled off.